"Deprecated" and "Removed" are standing headings in the Model Context Protocol (MCP) specification's `changelog.mdx`. SEP-2596, the Specification Feature Lifecycle and Deprecation Policy (created 2026-04-17, Final), introduced them alongside the Major/Minor/Other groupings that already existed. An entry goes under "Deprecated" in the changelog of the revision that carries a feature's deprecation. An entry goes under "Removed" when a feature is deleted, and it links to the deprecation SEP and to the last Final revision in which the feature was present.